Each time a customer clicks "Plan my garden," a landscaping app's server defines a brand-new assistant with the same model, prompt and tools, then starts the work. The developer suspects that the repeated setup is wrong.

It is. In Claude Managed Agents (beta), agents are persistent: one is created during setup, its ID is stored, and creation stays out of the request path. A session needs an agent that already exists. With the Anthropic Go SDK, each click calls only `client.Beta.Sessions.New`, pointing at the agent and the environment by ID:

```go
session, err := client.Beta.Sessions.New(ctx, anthropic.BetaSessionNewParams{
    Agent: anthropic.BetaSessionNewParamsAgentUnion{
        OfString: anthropic.String(agent.ID),
    },
    EnvironmentID: environment.ID,
})
```

When a specific agent version is needed, the typed `OfBetaManagedAgentsAgent` variant takes the place of `OfString`. Go SDK 2.16.0 and earlier name that field `OfBetaManagedAgentsAgents`.